**Q: I've drafted plenty of research notes, but I want to match the initiating-coverage skill's format exactly. Which disclosures does its template list as required?**

There are five items under "Required Disclosures" in the equity research initiation report template of the initiating-coverage skill, part of the equity-research plugin in Anthropic's anthropics/financial-services repository. In the template's order, they are analyst certification, important disclosures, company-specific disclosures, legal entity disclosures and other regulatory disclosures.

They sit in the closing part of the report, on pages 35 and beyond, after Appendices A through D. The repository's README states that users are responsible for verifying outputs and for compliance with the laws and regulations that apply to their firm.